Adobe CX Enterprise Coworker is a plugin in the Claude marketplace. Its listing page is found at claude.com/marketplace/plugins/adobe-marketing-agent, so the URL slug, adobe-marketing-agent, differs from the displayed name. The listing carries the tagline "Drive CX Workflows" and includes an "Add to Claude" link, through which the plugin can be added to Claude.